**Run or read: how do I word a script reference in an Agent Skill?**

*I always figured Claude ought to study a script's code before doing anything with it.*

Usually it should simply run it. Your Agent Skill instructions need to make clear which of two uses you intend:

- **Run the script**, the most common case: "Run `analyze_form.py` to extract fields"
- **Read it as reference**, meant for complex logic: "See `analyze_form.py` for the field extraction algorithm"

Both sentences name the same file, and the wording tells Claude which action to take. For most utility scripts, execution is preferred because it is more reliable and efficient. Keep the "See" wording for cases where Claude needs the complex logic itself as reference.